Consider a service that must report that request `req_2abc3def` has an invalid email, and wants Claude to write that report as a JSON response body. The body has to match a set format, with fields for status, data, errors and metadata. The fitting Claude API feature is structured outputs: the developer sends a JSON schema for the body with the request, and Claude's answer follows that schema.